Employees' bank details, phone numbers and email addresses are never passed on, and Ramp records are not kept by Numbers Game but fetched when a user asks and handed to Claude. Those are the data-handling claims made on the Claude marketplace for NumbersGame Ramp, the read-only plugin through which accounting firms view a client's Ramp spend next to its QuickBooks Online or Xero books.